At an architecture practice, staff lost access to their SharePoint files from Claude after an update. Priya, the network administrator, was puzzled, because her routing script already let Microsoft Graph bypass the company proxy.

The likely cause is a change in Claude Desktop v20.24353.0 (2027-01-05) to the built-in Microsoft 365 connector. It concerned setups where the script named by `egressProxyPacUrl`, which decides whether a host is reached through the proxy or directly, sends Microsoft Graph direct. In those setups the connector began following the script for its other hosts too. A script that exempts only Graph can therefore route the remaining Microsoft traffic into a proxy that can't handle it.

If Priya's proxy can't carry Microsoft sign-in, SharePoint, or `*.svc.ms`, she should edit the script to return `DIRECT` for those hosts.